Priya manages operations for a small insurance brokerage, and her agents keep switching between their customer database and their phone app all day. She wants calls and texts to happen inside the customer records system, and she asks a developer where to begin.

The Zoom plugin, a partner-built plugin in Anthropic's knowledge-work-plugins GitHub repository, includes a use-case guide for this job, titled "Zoom Phone Smart Embed CRM Integration". A CRM is a customer relationship management system. The guide describes building CRM communication workflows by combining three pieces: Zoom Phone Smart Embed, which places Zoom Phone in a CRM side panel; Zoom Phone APIs authenticated with OAuth; and webhook/event ingestion. Priya's developer can find it in the repository at `partner-built/zoom-plugin/skills/general/use-cases/zoom-phone-smart-embed-crm.md`.